The eval-audit-and-sweep guide recommends keeping a sweep's runner and plotter as two separate scripts. The runner takes a trial identifier, writes one results file per trial, and skips completed cells (model and parameter combinations) when re-invoked. The files are named like this:

```
sweep_results_<trial>.json
```

The plotter globs those JSONs, averages across trials and draws. With this split, plot iterations cost nothing, and adding or swapping a model later reruns only the missing cells.